`--forward-subagent-text` is a Claude Code CLI flag, available in v2.1.211 or later, that emits the text and thinking blocks of subagents into the output stream. They arrive as `assistant` and `user` messages with `parent_tool_use_id` set, which lets you reconstruct each subagent's transcript. The flag requires both `--print` (`-p`) and `--output-format stream-json`:

```bash
claude -p --output-format stream-json --verbose --forward-subagent-text "query"
```

Leave it off, and Claude Code omits the text and thinking blocks of a subagent that runs in the foreground. Setting the `CLAUDE_CODE_FORWARD_SUBAGENT_TEXT` environment variable enables the same behavior.